**Caching a prompt whose parts change at different rates**

Consider a Claude API prompt with tool definitions that stay fixed, context that is refreshed once a day, and a conversation that grows each turn. Prompt caching is a prefix match, so a change invalidates what follows it, and each transition between these parts is a useful place for a breakpoint. The top-level `cache_control` field (automatic caching) yields a single breakpoint, which is too few for this layout. Marking each boundary calls for explicit breakpoints, written as `"cache_control": {"type": "ephemeral"}` on the content blocks where the stable parts end.